**Core Maintainers and Lead Maintainers over MCP extensions**

The Core Maintainers of the Model Context Protocol (MCP) hold authority over every extension. SEP-2133, the earlier proposal that defined extensions, gave them that authority, and SEP-3392 (Extension Lifecycle, created 2026-09-25) leaves it in place. It includes the ability to modify, deprecate, archive or remove an extension. Lead Maintainers sit above these decisions: they retain a veto over each Core Maintainer decision that SEP-3392 describes, in line with the MCP governance roles.